**Small artifacts that outlive a Messages API response**

A schema and a fingerprint are what two Claude features hold on to after a `/v1/messages` response, while prompts and outputs go unstored. The JSON schema belongs to structured outputs and remains cached for as long as 24 hours after it was last used. The fingerprint, made of token-count estimates and cryptographic hashes, belongs to cache diagnostics (`diagnostics`) and is held briefly so the following request can be compared. HIPAA readiness covers only the first, provided protected health information stays out of the schema. For zero data retention, both are rated "Yes (qualified)".